**Q: If business teams at World Wide Technology build their own tools in Claude, who makes those tools fit for the whole company?**

WWT's own engineers do. At World Wide Technology (WWT), a technology solutions provider, business teams such as sales operations prototype the tools they need in Claude. The engineers who moved to agentic coding with Claude in February 2026 are the same people who then harden those prototypes for company-wide use. Agentic coding means that Claude carries a coding task through many steps instead of suggesting one line at a time. Anthropic's WWT case study presents this engineering work as what lets the approach scale, because a tool that begins with a single team can reach everyone at WWT who needs it.